During a review of a compromised employee account, Ravi could trace activity in email and file storage, but he had nothing watching the company's use of Claude. He ended up asking colleagues what they remembered.

Daylight Security is one of the integrations built on the Claude Compliance API, and it monitors Claude usage in an organization for security investigations and compliance purposes. The Compliance API, available to Claude Enterprise plans and Claude Platform customers, is how security platforms receive Claude activity. Enterprise data includes conversation content and activity feed events such as user logins; Platform data is limited to activity feed events.

Ravi's company is a Claude Enterprise organization linked to a parent organization, so the parent's Primary Owner enables the API and the setting applies to every linked organization. With an access key created, he follows the Daylight Security setup guide.